**Inspecting Claude Office add-in storage without changing it**

To see what Claude Office add-in data a machine holds without touching Office, run the export script for that platform and pass it no arguments; it reports its findings and stops there. Even when it makes a copy, the only place it writes is the output folder you choose, so nothing inside Office is altered, relocated or removed. The `claude-for-msft-365-install` plugin from Anthropic ships one such read-only script per platform: Windows uses `scripts/export-addin-data.ps1`, and macOS uses `scripts/export-addin-data.sh`.

```powershell
.\scripts\export-addin-data.ps1
```
```bash
./scripts/export-addin-data.sh
```